The `public` modifier is what puts a field or getter into a structured outputs schema by default when the Claude Java SDK derives the JSON schema from a class. Members without it are skipped. Two Jackson annotations reverse the default: `@JsonIgnore` drops a `public` member, and `@JsonProperty` brings in a non-`public` one. The schema for this class has `title` and `isbn`, but neither `genre` nor `shelf`.

```java
static class Book {
    public String title;

    @JsonIgnore
    public String genre;

    @JsonProperty
    private String isbn;

    private String shelf;
}
```